Two versions of a bridge-model simulator for engineering students run side by side, one on `claude-mythos-5-1` and one on `claude-fable-5-2`. Both ask `claude-fable-5-1` for a strategy first, yet only the first version gets past a 400.

The Claude API advisor tool (beta `advisor-tool-2026-03-01`) restricts which advisor (the tool's `model`) each executor (the request's `model`) may consult. The 5.1 and 5.2 Fable and Mythos executors take only Fable or Mythos advisors:

| Executor | Accepted advisors |
|---|---|
| `claude-fable-5-1`, `claude-mythos-5-1` | `claude-mythos-5-2`, `claude-fable-5-2`, `claude-mythos-5-1`, `claude-fable-5-1` |
| `claude-fable-5-2`, `claude-mythos-5-2` | `claude-mythos-5-2`, `claude-fable-5-2` |

A 5.2 executor returns a 400 for any other advisor, the 5.1 models included. That is why `claude-fable-5-1` fails for `claude-fable-5-2`. Either 5.2 model is valid for all four executors, so both versions can share this tool:

```json
{"type": "advisor_20260301", "name": "advisor", "model": "claude-mythos-5-2"}
```